`Anthropic::Boolean` is the type for true-or-false fields in a structured outputs class in the Claude Ruby SDK. It appears alongside types like `String` in a subclass of `Anthropic::BaseModel`:

```ruby
class TicketTriage < Anthropic::BaseModel
  required :category, String
  required :urgent, Anthropic::Boolean
end
```

Passing this class to `messages.create()` as `output_config: { format: TicketTriage }` is enough. The SDK derives a JSON schema from the class, transforms it, and places the parsed result on the response's `parsed_output` attribute as a typed Ruby object.